**Questions and answers: limits and role of the custom-connector skill**

*What is it?* The custom-connector skill belongs to Claude for Manufacturing, a reference-implementation plugin in Anthropic's anthropics/claude-plugins-official repository. It connects manufacturing systems to the plugin.

*Is it one step in a larger workflow?* No. The plugin has five named chains of skills, and custom-connector sits outside all of them by design, as the `onboarding` skill does. It is a utility that widens what every other skill can reach.

*How is it measured?* Two metrics apply: systems reachable per customer, and time to first data from an unsupported system.

*When must Claude stop?* If the vendor's terms prohibit third-party access or direct schema reads, Claude stops, because that is a legal question for the customer rather than an engineering one. ITAR or export-controlled data in scope is a blocking gate, and work does not proceed without explicit clearance.

*What if two systems each claim to be the source of truth for one record?* Claude brings the conflict into the open and does not quietly choose a winner. The skill classes it as a business decision, not a mapping decision.

*Whose name goes on an approval?* Claude asks for it and never takes it from the account.

*How does it pass work to other skills?* A record meant for another skill is saved and summarised, not pasted into the reply as raw YAML, and memory blocks are written where the plant's memory lives. These rules and the approval-name rule come from the plugin's shared `replies.md` file.